Suppose a trial participant arrives at an emergency room at 3 a.m. and the doctor must know whether she received drug or placebo. A principal investigator wants his protocol to be ready for that night. The clinical-trial-protocol skill in Anthropic's anthropics/healthcare repository has Claude write unblinding procedures, the rules for revealing treatment assignment, in protocol Section 6.4 for blinded trials. Emergency unblinding is permitted in a medical emergency that requires knowledge of the treatment. The protocol explains how to do it, through a 24/7 phone line or a break-the-seal envelope, and what documentation is required. It must also specify whether the participant continues or discontinues after emergency unblinding. Planned unblinding is described separately, with its timing stated as after database lock or after the primary analysis.